An indie developer's dashboard has two annoyances. It calculates for itself when each scheduled agent job will next run, and forms requested by MCP servers show their fields shuffled, because the transport in between does not preserve the order of JSON object keys.

Version 0.3.299 of the TypeScript Claude Agent SDK added a field for each. The CronCreate and CronList tool outputs gained `nextFireAt`, the time of the next run in epoch milliseconds. It is optional, so the dashboard should handle its absence.

The `elicitation` control request, which carries a form from an MCP server, gained `property_order`: the form's field names in the order the server listed them. It was meant for hosts whose transport keeps no JSON object key order. Rendering the fields by walking `property_order` restores the server's sequence.